**Q: We've been tweaking our Claude prompts on Bedrock by gut feel for months, and honestly I'd like to measure whether changes help. Does the Claude Academy Bedrock course teach how to test prompts?**

It does, in the "Prompt evaluations" module of "Claude with Amazon Bedrock" on Claude Academy. After an opening lesson titled "Prompt evaluation", the module covers a typical eval (evaluation) workflow, then generating test datasets, then running the eval. Its last two lessons take up two ways of scoring results: model based grading and code based grading. A quiz on prompt evaluations follows. In the course outline, this module sits between "Working with the API" and "Prompt engineering", so you meet evaluation before the prompt-writing techniques.